**`toggleMcpServer()` and `toggle_mcp_server()` in the Agent SDK**

`toggleMcpServer()` in the TypeScript Agent SDK and `toggle_mcp_server()` in the Python Agent SDK turn a disabled MCP server back on. In TypeScript, call it with `enabled` set to `true`. In Python, set `enabled` to `True`. Use them when a tool result reads `MCP server "<name>" is disabled — re-enable it via /mcp to use its tools` and Claude needs that server's tools in your application.